# Decision Guide: Changing Data Under clean-data-xls

The clean-data-xls skill in the financial-analysis plugin of Anthropic's anthropics/financial-services repository sets conditions on how Claude alters a spreadsheet. These questions follow its rules.

**May the original cells be overwritten with computed values?** Only in two cases. One is that the user explicitly asks for it. The other is that no sensible formula equivalent exists, as with encoding or mojibake (garbled character) repair.

**Is the operation destructive?** Removing duplicates, filling blanks and overwriting originals all are, and the skill tells Claude to confirm with the user before doing any of them.

**What counts as a duplicate?** The skill looks for exact-duplicate rows and also for near-duplicates, which differ in case or whitespace. Removing either kind falls under the confirmation rule.

**What about empty cells?** An empty cell in an otherwise-populated column is detected as a blank. Filling it needs the user's confirmation first.

**What about a column with a few odd entries?** A column that is 98% numbers but has 3 text entries is the skill's example of mixed types, and the skill's description says such columns are flagged.

**Which fix comes next?** The categories run in a set order: whitespace, then casing, then number conversion, then dates, then deduplication. Whitespace and casing, the two differences that define near-duplicates, are thus handled before rows are deduplicated.

**When can the next category begin?** After Claude has shown the user a sample of what changed in the current category and received confirmation.

**What gets reported?** A before/after summary of what changed.